Five tool names appear together on one Claude marketplace listing: `suggest_places`, `prepare_call`, `place_call`, `answer_question` and `get_call_result`. They belong to a plugin that places real outbound phone calls to US businesses and returns a structured result, including a transcript and what the business said. The plugin that provides these five tools is PlaceCall.